**An old snippet in our wiki reads a Claude model like this, and it crashes for me. What's the fix?**

```python
m = client.models.retrieve("claude-opus-4-8")
ok = m.capabilities["structured_outputs"]["supported"]
```

Swap the brackets for dots. In the Python SDK, every field on a Models API model object is a typed attribute, and that includes `capabilities`. Dictionary-style bracket access on the model object or on its `capabilities` raises `TypeError`, so `m["max_tokens"]` fails for the same reason. The working version is:

```python
m = client.models.retrieve("claude-opus-4-8")
if caps := m.capabilities:
    ok = caps.structured_outputs.supported
```

The added `if` deals with a separate matter: `capabilities` can be `None`. The names along the path stay the same as the keys you were using, and only the access style changes.